**Code review: a route change on a Helm-installed MCP tunnel**

A teammate running an MCP tunnel on Claude Platform added one route, deleted another, and proposed this command. MCP tunnels are in research preview, and access has to be requested before they can be tried.

```bash
helm upgrade mcp-tunnel \
  oci://us-docker.pkg.dev/anthropic-public-registry/charts/mcp-tunnel \
  -n mcp-tunnel \
  --reuse-values
```

*Comment 1: pin the chart.* With no `--version` flag, the upgrade may pull a newer chart than anyone intended. Pass the flag every time.

*Comment 2: drop `--reuse-values`.* Routes are the entries under `gateway.config.routes` that hold the addresses of upstream MCP servers, meaning the servers the cluster can reach behind the tunnel. Helm's deep merge can silently leave a deleted route in place, and this change deletes one. Keep a complete `values.yaml` and apply it:

```bash
helm upgrade mcp-tunnel \
  oci://us-docker.pkg.dev/anthropic-public-registry/charts/mcp-tunnel \
  --version 2.1.0 \
  -n mcp-tunnel \
  -f values.yaml
```

*Comment 3: the test plan is narrower than it needs to be.* The description says the new route cannot be checked until someone builds a Managed Agent. A tunneled upstream server has two possible consumers: a Managed Agent, or a request to the Messages API. Either one exercises the full path from Anthropic's side. Point it at `https://<route>.<your-tunnel-domain>/<path>`, with the new route key as `<route>` and the path that the server serves at as `<path>`.

*Comment 4: say where to look on failure.* Add both container logs to the rollout notes: `kubectl -n mcp-tunnel logs deploy/mcp-tunnel -c mcp-proxy`, then the same command with `-c cloudflared`.